Priya runs engineering for an online music school, and the teachers want to save lessons, pause during breaks and carry on afterwards. The lessons run in the browser on the Zoom Video SDK for Web, and she needs one place that explains how to control recording from code.

That place is in Anthropic's knowledge-work-plugins GitHub repository. The partner-built Zoom plugin there, a Claude plugin for planning, building and debugging Zoom integrations, has a video-sdk skill with a guide titled "Cloud Recording", at `partner-built/zoom-plugin/skills/video-sdk/web/examples/recording.md`. The guide covers starting and stopping a cloud recording, pausing and resuming it, checking the recording status, listening for recording events, and handling individual recording consent, in which participants accept or decline being recorded. It gives JavaScript examples for each of these.